Jun is a data analyst who writes Python comfortably but has never sent a request to a language model. He has basic questions about how to authenticate, how to keep a back-and-forth exchange going, and how to get output in a shape his scripts can parse. The place to begin is "Accessing Claude with the API", the starting point for fundamentals in the Claude Academy course "Claude on Google Cloud". It covers API authentication, basic requests, conversation management, system prompts and structured output generation. Authentication and basic requests answer Jun's first question, conversation management answers the second, and structured output generation answers the third. He needs a Google Cloud account with Agent Platform access to take the course.